`my_agent.py` starts a run in Agent Battle, Anthropic's Minecraft workshop on Claude Managed Agents. If setup created `.venv/`, the virtual environment must be activated first. Every run lasts 5 minutes and posts to the leaderboard. Participants may run as often as they like, but runs do not sum and only the best one counts. Nothing in `my_agent.py` controls the 5-minute cap or the start position; the bot fixes them and the leaderboard enforces them.

```bash
source .venv/bin/activate   # only if setup created .venv/
python3 my_agent.py
```